Suppose you have a fixed subagent prompt in a file and want to add some text for a single Claude Code run. Edit the extra text into the file first, then launch `claude` with only `--append-subagent-system-prompt-file`. Adding the inline flag `--append-subagent-system-prompt` to that same command does not join the two. No session starts, the exit code is 1, and the output reads `Error: Cannot use both --append-subagent-system-prompt and --append-subagent-system-prompt-file. Please use only one.`